After locking down every decision his support-diagnostics agent could make, a telecom engineer finds that it handles unusual faults poorly. Loosening everything feels risky, so he needs to know which parts to fix in place and which to leave open.

The Outtake team drew this line while building the Recon Agent, its long-running cyber investigator built on Claude. Its recommendation in Anthropic's July 22, 2026 article is to hardcode guardrails at the orchestration layer, the level that sets which steps always happen, such as "always do X, Y, Z when investigating a domain." Those constraints should not reach into low-level judgment calls. The team's reason is that "the improvisation space is where the best results come from."

Applied to the telecom agent, the steps required on every ticket would be hardcoded, and the agent would stay free to improvise wherever a fault calls for judgment.